"Raise barrier" is a function that a parking garage's agent may request from the garage's Rust controller. For refused requests the developer has been sending back a made-up output string, "not permitted", and wonders whether that is needed.

Claude Managed Agents (beta) has two refusal paths for a custom tool, and the client runs the tool in neither. If the `AgentCustomToolUse` event arrives with `evaluated_permission` of `Deny`, the server answers the call and the client sends nothing. If it arrives as `Ask` and the attendant says no, the client sends `user_tool_confirmation` with `Deny` and keeps the call out of its approved calls.

```rust
// Arms of: match &call.evaluated_permission
// Permission is BetaManagedAgentsAgentEvaluatedPermission
Some(Permission::Ask) => {
    let allowed = approve(&call.name, &call.input);
    confirm(&call.id, allowed).await?;
    if allowed {
        approved.insert(call.id.clone(), call);
    }
}
Some(Permission::Deny) => {}
```

`approve` asks the attendant, `confirm` sends the confirmation, and `approved` is a `HashMap` of calls waiting to run.